The **Telemetry endpoint** setting in Claude for Government names a telemetry collector. When it is set, the pane of Claude for Microsoft 365, the early access Office add-in for Excel, Word, and PowerPoint, sends its telemetry from each device directly to that collector. Two conditions follow. The collector must be reachable from users' networks, and it must accept cross-origin requests from the agency's Claude for Government host, which is the add-in's origin.